Reddit Ads by Markifact, a plugin in the Claude marketplace, covers targeting, management and reporting through Markifact's Reddit Ads MCP. Markifact's listing says the MCP targets communities, interests and keywords. The listing adds that it manages budgets and audiences and pulls reports, and that every change waits for the user's approval.